**We already have a credential sitting in one of our Anthropic vaults and want Terraform to manage it. Can I import it with only the credential's ID?**

The credential ID alone is not the import format. The `anthropic_beta_vault_credential` resource in the Anthropic Terraform provider supports import through the `terraform import` command, and the import ID combines two values: the vault ID first, then a slash, then the credential ID. A credential's own ID has the form `vcrd_...`. The command looks like this:

```shell
terraform import anthropic_beta_vault_credential.example_beta_vault_credential '<vault_id>/<credential_id>'
```

Substitute your real identifiers for `<vault_id>` and `<credential_id>`, and use the address of your own resource block in place of `anthropic_beta_vault_credential.example_beta_vault_credential`.